A script for a used-bookstore inventory assistant sorts results into "rejected" and "accepted." It edits `system` in a saved conversation, resends it to Claude Haiku 5.5 with the beta header `thinking-binding-controls-2026-08-01` and `prefix_mismatch_behavior` unset, and reads the status code.

Two buckets are one too few. This test probes the prefix check, which fails a thinking block whose system prompt changed after Claude wrote it, and the Claude API can respond in three ways:

| Response | Meaning |
| --- | --- |
| 400 error saying `bound to a different conversation` | Error case |
| 200, `thinking_mismatch_allowed` entries in `input_transformations` | No error; failing blocks reached Claude |
| 200, empty `input_transformations` | No block failed; nothing learned |

For the third result, the script should report the test as inconclusive, and the developer should confirm that the conversation holds a thinking block from Claude Haiku 5.5. Any result describes only that request.